**Decision record: why Binti chose Claude**

**Context.** Binti is a small North American technology company that partners with state, county and private child welfare agencies to streamline complex processes, so that every child can have a family. It needed an AI partner that could handle sensitive family data securely while respecting the human element of social work.

**Security requirements.** Binti translated agencies' need for protected personal information into three conditions for any AI partner:
1. HIPAA compliance.
2. SOC 2 certification.
3. Guarantees against training on client data.

**Evaluation method.** The company tested multiple AI models with mock family interviews.

**Outcome.** According to Anthropic's case study, Binti selected Claude because it excelled at both security and appropriate boundaries. On security, Felicia Curcuru, Binti's co-founder and CEO, said: "Anthropic prioritizes security and trust above everything else. They don't train on our data and made HIPAA compliance straightforward."

On boundaries, Curcuru described how the AI works within Binti's product: "The AI accurately captures what families say and places it in the right form fields, but it never makes judgments about whether a family is suitable." She said that its purpose is to support social workers, not to make decisions on their behalf.

**Implementation.** Binti integrated Claude through the Claude Platform, aiming for more informed decisions and less administrative time for social workers. Anthropic files the case study under "Beneficial Deployments" and calls the work an important social services partnership in the broader "AI for Good" initiative.